**Q: My Flask-style app crashes whenever `client.messages.create` fails. What's a sensible set of `except` blocks for Claude in Python?**

Use four clauses from the Anthropic Python SDK, with the specific status classes ahead of the general one:

```python
try:
    msg = client.messages.create(...)
except anthropic.NotFoundError as e:
    ...
except anthropic.RateLimitError as e:
    ...
except anthropic.APIStatusError as e:
    print(e.status_code, e.message)
except anthropic.APIConnectionError as e:
    ...
```

`NotFoundError` is a 404, for example a bad model ID. `RateLimitError` is a 429, where you back off and retry, unless a monthly spend cap caused it. `APIStatusError` picks up any other non-2xx HTTP response and exposes `status_code` and `message`. `APIConnectionError` means the network failed before a response arrived. If another status needs its own handling, add its class above `APIStatusError`.